**Two teammates disagree. One says Claude's earlier reasoning stays in the conversation, the other says the API removes it. Who's right?**

Both can be, because on the Claude API the behavior depends on the model. Some models keep thinking blocks from previous assistant turns by default; Claude Sonnet 4.6 is one, and there the kept blocks count toward the context window like other input tokens. Other models, such as Claude Haiku 4.5, have those blocks stripped automatically when you pass them back. Neither default is permanent. A feature called thinking block clearing overrides the model's default in either direction, so you can drop blocks on a model that keeps them or retain them on a model that strips them.